**Q: I thought it would be a nice touch to have the Anthropic Java SDK tidy up requests before sending them, like filling in a default or catching a bad value early. Surely reviewers would welcome that?**

They are told to flag it. REVIEW.md in anthropics/anthropic-sdk-java, which holds the repository's code review instructions, lists two relevant items to report as Important. One is "a client-side copy of validation that the API does." The other is "code that validates, reorders, defaults or drops part of a request the caller built." Filling in a default on a caller's request falls under the second item, as does reordering the request or removing part of it. Catching a bad value that the API already validates falls under the first, and validating part of the caller's request is named in the second as well.